**Values of `organization_type`**

`organization_type` is an optional field on each organization returned by `GET /v1/compliance/organizations` in the Claude API's Compliance API, and it states the kind of organization. Three string values are defined:

- `claude_enterprise` marks a claude.ai organization on the Enterprise plan.
- `claude_team` marks a claude.ai organization on the Team plan.
- `claude_platform` marks a Claude Console organization.

The field is null for any other kind of organization, and more values can be added.